An office manager is asked by colleagues which of them can talk to Claude aloud, since some have personal Free accounts and others sign in through the company's Enterprise plan. All of them can. Claude's voice mode, the feature for spoken conversations with Claude, is available on every plan: Free, Pro, Max, Ultra, Team, and Enterprise. It runs on Claude Mobile for iOS and Android, on Claude Desktop, and on the web. It is built to work best from a phone, so the manager should point people to the mobile app first. A colleague who wears an Apple Watch can also talk with Claude from the watch. The manager should mention one cost: spoken conversations are not a separate allowance. They count toward the regular usage limits of whichever subscription plan the person is on.